Before committing engineering time, the CTO of a subtitle-translation service wants a firm number for what tuning the Claude setup will save. An engineer offers figures measured on benchmark evals, tests that score model output on representative tasks.

Those figures have a limited job. Cost and quality numbers for Claude from representative benchmark evals indicate the shape of results to anticipate. For example, a stronger model tends to spend fewer tokens on the same task, which is a measured direction and not a fixed magnitude. They are not a forecast for subtitle translation. The numbers should always be re-measured on the application's own eval, so the engineer runs the candidate configurations against the service's scored subtitles, with caching health confirmed first, and gives the CTO those results.